**Briefing: setting up a Claude Code pilot group**

This briefing is for an engineering leader who is starting a Claude Code rollout. It follows the advice in Anthropic's guide "Scaling agentic coding across your organization."

**Who belongs in the pilot.** Anthropic recommends a group of 20-50 developers, chosen from people who are already comfortable with AI-assisted tools. The guide describes them as "your future agentic coding champions" and not just early adopters.

**Hands-on use.** Pilot developers should spend time using Claude Code for common use cases. The guide calls this the best way to realize what customizations are useful and to make sure the tool works well with your codebase.

**Custom slash commands.** The pilot group should create its own slash commands, which are Claude Code commands whose names begin with a slash, tailored to the organization's codebase and standards. Anthropic suggests three examples:

- `/migrate-db` for database schema updates
- `/add-feature` with company-specific boilerplate
- `/fix-security` for common vulnerability patches

**A shared channel.** The guide tasks the group with establishing a dedicated Slack or Teams channel, where developers share best practices, troubleshoot issues and hold broader discussion.

**Authentication helpers.** Pilot users should also build wrapper scripts that handle authentication for third-party tools, with AWS and GCP as the guide's examples.